`meeting:update:live_meeting_chat_message` and `meeting:delete:live_meeting_chat_message` are the Zoom granular OAuth scopes for live meeting messages. According to the scopes reference in the partner-built Zoom plugin for Claude, the first goes with the endpoint that updates a live meeting message and the second with the endpoint that deletes one. Both are also listed with an `:admin` suffix, and neither has a `:master` variant listed.